The Voltn connector gives Claude the ability to read and summarize files that a user keeps in Voltn, a European file sharing and collaboration platform. The formats named in its Claude marketplace listing are Word, PDF and text documents. Reading is not limited to the current copy, since earlier versions of those files are covered as well.